**Reusing an environment definition across platforms**

A JSON definition with a `name`, `config` and `description`, such as the `python-data-analysis` cloud environment with limited networking and pip packages, appears unchanged in the examples for the Claude API, Claude Platform on AWS and Google Cloud (Anthropic managed). Porting it means adjusting three things: the URL, the credentials (Anthropic API key, AWS SigV4 signing, or a gcloud access token), and the workspace, given by header on AWS and by path on Google Cloud. The operation in every case is the beta Create Environment endpoint.